Hana, a careful engineer, adds a guard to the Anthropic SDK for Java that inspects what the server sent back, arguing that the error message will be clearer.

REVIEW.md in anthropics/anthropic-sdk-java flags this as Important. It covers a new runtime check of an API response, including a model's tool input, or a new runtime type check of input the caller's types cover, where the code could go on without it. A clearer error for a value that would fail anyway isn't a reason; neither is being more idiomatic or more robust.

Four cases are exempt: a null check on an optional value; a value that decides a security or permission question; a tool runner parsing a model's tool input into the tool's declared type; and reading into an error body that may not be an object, where that read would otherwise throw, though the fields it reads still pass through as-is.